Claude Sheets, Claude's built-in spreadsheet (beta on Pro, Max, Ultra, Team, and Enterprise plans), supports four ways of working in a sheet. You can ask Claude for changes, like "Highlight anything that's overdue." You can select cells, right-click, and choose "Ask Claude" to ask about that range. You can edit directly by typing in cells and writing formulas with over 250 functions. You can also comment on cells, and a comment goes to Claude when "Send to Claude" is checked. People from outside your organization can't add comments.